`compose.config.oidc.yaml` holds the server's settings when the self-hosted Claude Managed Agents Compose stack runs with the mock sign-in provider, enabled through `docker-compose.oidc.yml`. In that setup, make your changes there and not in `compose.config.yaml`. After editing, restart the server from a terminal where `COMPOSE_FILE` is exported as `docker-compose.yml:docker-compose.oidc.yml`:

```bash
docker compose restart cma-server
```